A product designer, Noor, messages Claude directly in Slack and gets one line back: "Your Claude admin has disabled sending direct messages to Claude." Hoping to get around it, she mentions Claude in a group direct message with two teammates. The same reply appears.

The workaround fails because of what the message means in Claude Tag, Anthropic's Claude agent in Slack. Direct messages (DMs) are turned off organization-wide, and that covers group DMs too. Claude gives this reply both when someone DMs it and when someone mentions it in a group DM.

Noor has two options. She can ask her question in a channel instead, mentioning `@Claude` there. If her team wants DMs with Claude, she can ask an Owner of her Claude organization to turn DMs back on.